**Restoring folder access and approvals in Claude**

Claude asking again about connector actions you had already approved in the Claude Science app is expected, since the app's permissions aren't transferred. Selecting "Always allow" at the prompt restores the approval, and the setting also appears under Plugins or Customize > Connectors, depending on your sidebar. Folder access is granted through the Claude desktop app's + menu, while the chat box holds the Auto or Manual choice. On Team and Enterprise, some of these choices may be restricted by an admin.